"Did it save or not?" asks a developer at a veterinary clinic network. Her provisioning job sent a secret for the appointment system and got a `503`. Fearing a double entry, she starts sketching a lock file that would stop the job from ever sending the same secret twice.

The response from the Claude Tag API (beta, Claude Enterprise organizations only) already answers her worry. Its `error.details.error_code` is `create_outcome_unknown`, with this message:

```text
the credential may or may not have been stored; send the request again, which adds no duplicate
```

The API couldn't confirm that it added the credential to the Bundle, the resource that holds it. She should resend the request, and no lock file is needed. If the resend returns `409` with `credential_already_exists`, the credential in `error.details.credential_id` is usually the one that the first request added, so nothing more is required.